**Where server and UI code go in an MCP App**

Two kinds of code make up a TypeScript MCP App (an interactive UI for the Model Context Protocol), and a typical project stores them separately. Registering the tool and serving the UI resource is the server's job, and that code goes in `server.ts` in the project root. What the user sees and interacts with comes from the HTML page `mcp-app.html` and its TypeScript module `src/mcp-app.ts`. Alongside them sit `package.json` for scripts, `tsconfig.json` for the TypeScript compiler and `vite.config.ts` for bundling.